**The `Fixes` line in sentry-autofix pull requests**

A pull request from the sentry-autofix quickstart, a Claude Managed Agents example in anthropics/claude-quickstarts, carries a `Fixes` line naming the Sentry issue by its short ID. The README's example reads:

```
Fixes SHOP-1A
```

The agent does not merge its own work; a person reviews the pull request and merges it. Merging alone does not resolve the issue either. Sentry resolves it when a release contains the merge commit.